The sales plugin for Claude Cowork, as used at Anthropic, encodes how the team's best sellers work as five skills. The morning briefing organizes the day. Call prep pulls the full account context into one brief. Post-call follow-up drafts the email and updates the opportunity. Competitive intelligence tracks what is moving in the market, and asset creation generates custom collateral on demand. Anthropic says the briefing does its job in about two minutes, and that call prep which took thirty minutes of manual research now happens in the background during the previous call.